**`thinking.signature: Field required` after mapping Claude responses to my own class**

*My model class keeps a block's type and its thinking text, and I serialize from it on the next Claude API call. Surely the signature is optional metadata?*

```text
messages.{i}.content.{j}.thinking.signature: Field required
```

It is required. This 400 `invalid_request_error` says that the thinking block was rebuilt without its signature, which is what your mapping does. A thinking block can't be written by hand, so filling the field with a placeholder is no way out: a changed or empty signature fails as invalid.

Keep the block from the response and send that one back. The same goes for blocks with no thinking text, which are valid as long as they have a signature.